**Minimum I need to do to keep context across Anthropic API calls?**

Two things. First, maintain a list of all the messages in the conversation yourself, in your own code, including both what the user said and what Claude replied. Second, send that complete message history with every request.

Both parts are needed because the Anthropic API and Claude do not store any messages between requests. A list that you keep locally but don't send gives Claude nothing to work with, and a request holding only the newest message arrives with no earlier context.